Reading an Agent Skill's label and its newest-version pointer requires different keys after you leave the Claude Skills API beta (`skills-2025-10-02`). The label grows from a 64-character limit to 255, loses its per-workspace uniqueness, and falls back to a value derived from the `SKILL.md` `name` if you supply none. The pointer stops being an epoch-microsecond string like `"1759178010641129"` and becomes an ID like `"skver_01AbCdEfGhIjKlMnOpQrStUv"`. In code, replace `display_title` with `display_name` and replace `latest_version` with `latest_version_id`.